A workflow that should react when a PR is opened or synchronized uses `pull_request` or `pull_request_target`, and one that reacts to an issue being opened or assigned uses `issues`. New comments on issues or PRs arrive through `issue_comment`, comments on PR diffs through `pull_request_comment`, submitted reviews through `pull_request_review`, and comments on reviews through `pull_request_review_comment`. Custom events sent via API use `repository_dispatch`. All of these are events supported by Claude Code Action (`anthropics/claude-code-action`). Manual triggering with `workflow_dispatch` appears in the action's custom automations documentation labeled "coming soon".